A Ruby job that writes product descriptions for a furniture catalog gives each Claude call a 5-second limit. Its author notices that a failing item takes well over 5 seconds to report an error, and he isn't sure which exception to catch.

Both questions come down to how the Anthropic Ruby SDK handles timeouts. The exception it raises is `Anthropic::Errors::APITimeoutError`. A timed-out request is also retried by default, up to two times for three attempts in all, which accounts for the longer wait. Setting `max_retries` to 0 turns the retries off when a fast failure matters more.

```ruby
anthropic = Anthropic::Client.new(timeout: 5, max_retries: 0)

begin
  anthropic.messages.create(
    max_tokens: 1024,
    messages: [{role: "user", content: "Describe an oak side table."}],
    model: :"claude-opus-5-6"
  )
rescue Anthropic::Errors::APITimeoutError => e
  puts(e.cause)
end
```

The error's `cause` holds the underlying exception.